So that a user can change a Seedance 2.0 video plan before paying for it, Claude lays out the arithmetic first. The summary lists how many words the script has, how many seconds of speech that makes, how many segments result, and the length and credit cost of each one. A reply such as `"do it as 3 shorter segments"` or `"pad each to 15s"` overrides the proposal while no credits have yet been spent. Showing this math every time is a requirement of the QuickDesign skill's plan summary.